It is late on a Friday, and Mei, the on-call engineer at a game studio, notices a looping test job hammering the Claude API. She has a terminal open and no time to write a program, and she wants the job's key switched off with one command.

The Claude API's Disable API Key endpoint can be called with curl. She sets `API_KEY_ID` to the ID of the key she wants off and `ANTHROPIC_API_KEY` to the credential that authorizes her call:

```bash
curl https://api.anthropic.com/v1/organizations/api_keys/$API_KEY_ID/disable \
    -X POST \
    -H 'Content-Length: 0' \
    -H 'anthropic-version: 2026-10-21' \
    -H "Authorization: Bearer $ANTHROPIC_API_KEY"
```

There is no request body, which matches the `Content-Length: 0` header. The targeted key then stays off, with its requests refused, until it is enabled again.